**Q: We run Zilliz Cloud day to day. Am I right that the Zilliz plugin for Claude goes past search and handles admin work like backups and access roles too?**

Yes. According to its listing in the Claude plugin marketplace, the Zilliz plugin for Zilliz Cloud management contains 14 skills, and vector search is only one of eight areas they cover. The full list is cluster lifecycle, collection schema, vector search, index tuning, bulk import, RBAC (role-based access control), backups, and monitoring. Both items you asked about are on it: backups are named directly, and access roles fall under RBAC. Note that the two counts differ, with 14 skills covering those eight named areas. Zilliz makes the plugin.